A mobile developer is sketching a phone app for sales reps that shows each rep's meetings and hosts on one screen, often over weak connections. She wonders whether to call many separate Zoom endpoints or take another route. The Zoom plugin's GraphQL reference points to the Zoom GraphQL API, a single endpoint where the client names the exact fields it wants.

The reference recommends GraphQL over REST in five cases: fetching specific fields from complex nested data, making multiple related queries in one request, building mobile apps where bandwidth matters, working with interconnected user, meeting and webinar data, and prototyping or exploring the API. Her app matches several of these. The API is in beta and requires signup, so she should confirm that it covers the entities she needs.